**Q: I found SEP-985 on the MCP site. Can I just implement OAuth metadata discovery straight from it?**

Treat it as history, not as your spec. SEP-985, titled "Align OAuth 2.0 Protected Resource Metadata with RFC 9728," is a Standards Track proposal for the Model Context Protocol (MCP). sunishsheth2009 created it on 2025-07-16, and it was discussed in PR #985. Its status is Final, meaning it is preserved as a record of the design as accepted. Protocol changes made after finalization are not reflected in it. For requirements you have to meet today, go to the current MCP specification and its changelog, which are authoritative. SEP-985 is still worth reading to understand why the discovery rules took their shape.